Gwen runs a coding club at a community college and is preparing lab machines for a session where members will give Claude for Desktop a weather lookup written in Go. Some machines had Go installed long ago, and others never had it.

The session follows the Go version of the Model Context Protocol (MCP) "Build an MCP server" tutorial, which builds a server with the tools `get_alerts` and `get_forecast`. Its system requirement is Go 1.25 or higher. On each machine, Gwen checks the installation with:

```bash
go version
```

A machine showing 1.25 or later is ready. One with an older release, or with no Go at all, needs a download from go.dev, at https://go.dev/dl/. After installing, she runs `go version` again to verify the result before members create their projects.